**Q: I'm new to Claude Code. A coworker told me that out of the box it no longer asks me to approve each command. Is that right?**

Your coworker is right. Anthropic's article of August 7, 2026, "Running auto mode in production," states that auto mode is now the default setting in Claude Code. In auto mode, you are not asked to approve every command the agent wants to run. A classifier does the checking instead: it evaluates each action and blocks the ones that look potentially harmful. Actions are therefore still screened under the default setting, but the screening is done by the classifier and not by you clicking through a prompt for each command.